Ingrid leads a Model Context Protocol (MCP) working group whose topic has been overtaken by another effort. Some deliverables remain open, but she believes continuing would waste volunteers' time. Her instinct is to cancel the recurring call and let the group fade away.

The MCP project has a formal way to close a working group, called retirement. Either the group's Lead or a Core Maintainer proposes retirement, and the proposal must include a rationale. A Core Maintainer or a Lead Maintainer then approves it. On this route Ingrid cannot retire the group by her own decision. She writes up why the work should end, proposes retirement, and waits for approval from a Core Maintainer or Lead Maintainer. After retirement, the group's documentation is archived and its channels are marked inactive.